If Claude Sonnet 5.6 or Claude Opus 5.6 answers a schema-constrained request with a 400, inspect the schema that was actually sent. Metadata added with Zod's `.meta()` or Pydantic's `json_schema_extra`, or a schema taken from an MCP server, can bring in keywords outside JSON Schema. The Claude SDKs do not remove them from raw schemas or from tools marked `strict: true`. Structured outputs on these two models reject any such keyword, for instance the custom `x-order` here:

```json
{"type": "integer", "x-order": 2}
```